**Attached the wrong key to a workspace. Where's the detach option?**

**Answer:** There isn't one. Attaching a customer-managed key (CMEK), the key you hold in your own key management service, is permanent: it can't be detached or swapped. To use a different key on Claude Platform, create a new workspace with the new key and move your traffic to it.

As an Organization Admin, create and register the right key, open the **Data retention** page in the Claude Console, select the new workspace, choose the key under **Encryption key**, and save. Do this before the workspace serves traffic, because a key can take up to a day to take effect on one that already does. CMEK access is through Enterprise Frontier Safeguards (beta) or Enterprise Data Controls.